**I updated our policy engine with the issuer's new HTTPS address. That's the only downstream change, yes? Self-hosted Claude Managed Agents, coming from 0.17.0.**

That covers one place of four. When an upgrade from 0.17.0 or earlier moves the issuer off `http://`, the HTTPS URL has to be added wherever your other services match the issuer's URL:

- the rules and grants in your own authorization service (the policy engine you already handled)
- rules on the `actor_iss` claim of agent tokens
- rules on headers that you fill using `from: creator_issuer`
- rules on `principal.issuer` in callback requests for short-lived tokens

Go through the deny rules with particular care. One that you overlook raises no error; it simply stops applying.